**Could someone show me a full JSON body for creating an agent on Amazon Bedrock? I learn faster from something concrete.**

This body goes to `POST /anthropic/v1/agents`, the Create Agent endpoint of Managed Agents on Amazon Bedrock (beta). Replace the system prompt placeholder and the role ARN with your own:

```json
{
  "execution_identity": {
    "role_arn": "arn:aws:iam::111122223333:role/ExampleAgentRole",
    "type": "aws_role"
  },
  "model": "us.anthropic.claude-sonnet-5-5",
  "name": "My First Agent",
  "description": "A general-purpose starter agent.",
  "metadata": {"foo": "bar"},
  "skills": [{"path": "/workspace/skills", "type": "sandbox_path"}],
  "system": "<system prompt>",
  "tools": [{"type": "agent_toolset_20260401"}]
}
```

The `model` value is an inference profile ID with a geography prefix such as `us.`. Amazon Bedrock returns a 400 error for a Claude model name like `claude-sonnet-5-5`, for an ID with no geography prefix and for an inference profile ARN. The `skills` entry points at a folder in the session's sandbox, and `agent_toolset_20260401` configures the built-in agent tools.